**Troubleshooting: every Claude API request returns 429 and retries never succeed**

*Symptom.* Calls to the Messages API fail with HTTP 429 and error type `rate_limit_error`. The SDK's automatic retries fail too, and the response carries no `retry-after` header.

*Likely cause.* The organization has reached the monthly spend cap of its usage tier, which is the most it may spend on the Claude API in a calendar month. This condition shares its error type with an ordinary rate limit, so the type alone cannot identify it.

*How to confirm.* Inspect the response body. On the Messages API, `error.details.error_code` is `enforced_spend_limit_reached` when the cap is the cause:

```json
{
  "type": "error",
  "error": {
    "type": "rate_limit_error",
    "message": "You have reached your API usage limits: your organization has crossed its monthly API usage threshold, set based on your organization's API tier. You will regain access on 2026-09-01 at 00:00 UTC.",
    "details": { "error_code": "enforced_spend_limit_reached" }
  },
  "request_id": "req_018EeWyXxfu5pfWkrYcMdjWG"
}
```

The message opens with "You have reached your API usage limits" and names the date and time when access returns. You can also view the cap in the Claude Console at `platform.claude.com/spending/spend-limits`.

*Resolution.* Retrying does not help, because every attempt fails until access resumes. There are two ways forward. You can wait, since the pause ends at 00:00 UTC on the first day of the next month. You can also request a higher limit sooner, and moving to a higher tier restores access.